Fifty tool schemas do not all have to occupy Claude's context window from the first turn. On Claude Platform, a developer can hold them back and let Claude discover the ones it needs on demand, accepting one extra turn for the lookup. Two pieces make this happen. One is a tool search tool, added so that Claude has a way to find tools. The other is a marker placed on each tool definition that should wait until Claude asks for it:

```
defer_loading: true
```